**Setting tool permissions for a server that a plugin already provides**

Ana administers Claude Desktop at a marketing agency, where an installed plugin brings its own tool server. She wants to set that server's tool permissions without making the app start or connect to anything extra.

Claude Desktop v2.110.0 (2026-09-15) added the `transport` value `policy-only` for `managedMcpServers` entries. Such an entry sets `toolPolicy` for an MCP (Model Context Protocol) server that an installed plugin provides, matched by `name`, without the app connecting to or launching anything. It takes precedence over `orgPluginSettings` for that server in Chat, Cowork and Code.

Ana adds an entry with the server's `name`, her `toolPolicy` and `"transport": "policy-only"`. Earlier releases drop that entry, list it under Configuration parse errors in the diagnostic report, and apply `orgPluginSettings` instead, so she keeps the same permissions there while they remain in use. A list made only of `policy-only` entries must wait until every device has updated.